This `pricing` block for a Claude apps gateway's `gateway.yaml` combines an override row with a multiplier. The row sets Sonnet 4.6 rates, in USD per million tokens, for the upstream named `bedrock-eu`. The multiplier then meters every amount at 85%.

```yaml
pricing:
  multiplier: 0.85
  overrides:
    - upstream: bedrock-eu
      model: claude-sonnet-4-6
      input: 3.30
      output: 16.50
      cache_read: 0.33
      cache_write: 4.125
```

The block needs Claude Code v2.1.227 or later on the gateway server and an `admin:` block, or from v2.1.268 a `managed:` block with at least one policy.